When a host stops Zoom RTMS, the reason code is 1 (`STOP_BC_HOST_TRIGGERED`), and when a user stops it, 2 (`STOP_BC_USER_TRIGGERED`). A user leaving is 3 (`STOP_BC_USER_LEFT`), ejection by the host is 4 (`STOP_BC_USER_EJECTED`), and the meeting ending is 6 (`STOP_BC_MEETING_ENDED`). Disabled apps give 5 (`STOP_BC_HOST_DISABLED_APP`), 9 (`STOP_BC_ALL_APPS_DISABLED`) or 23 (`STOP_BC_ADMIN_DISABLED_APP`). A canceled stream is 7 (`STOP_BC_STREAM_CANCELED`), and a receiver's close request is 20 (`STOP_BC_RECEIVER_REQUEST_CLOSE`). The Zoom plugin's `rtms` skill in anthropics/knowledge-work-plugins places them in `RTMS_STOP_REASON`, which spans 0 `UNDEFINED` through 26.